**I run our org's Claude account. We built our own extension for Claude Desktop, and I also don't want people grabbing whatever extensions they like. Can I handle both?**

Yes, provided that you are an organization owner. Owners have two controls over desktop extensions, the installable packages that run Model Context Protocol (MCP) servers locally on users' machines for Claude Desktop.

First, an owner can upload custom extensions to the organization, which covers the one your team built. Second, an owner can control which desktop extensions users have access to through the desktop extension allowlist. The allowlist is the feature to enable and use for limiting what your people can get.